**alice** is the demo administrator offered by the mock sign-in provider on a self-hosted Claude Managed Agents Compose stack, a provider intended for throwaway data only. To sign in to the console as alice, open `http://127.0.0.1:8400/` in a browser on the same machine, click **Continue with SSO**, and select **alice**. Then choose **Sessions** in the sidebar and pick your session. That page updates while the agent works and accepts messages to the agent.